**Recognizing an external key identifier**

A value starting with the prefix `ekey_` identifies an external key config in the Claude API (beta). Code that runs against Claude Platform on AWS should not assume that prefix, because there an AWS KMS key's ARN can serve as the identifier. In either format, the value appears in the `id` field of the `BetaExternalKey` object that Create External Key returns.